**One of my skills has an 80-character name and a 900-character description. Does it fit on a stock self-hosted Claude Managed Agents server?**

The description fits and the name doesn't. A `SKILL.md` file's `description` can be as long as `skills.max_description_chars` (`CMA_SKILLS__MAX_DESCRIPTION_CHARS`) allows, and that defaults to `1024`, so 900 characters is fine.

The `name` is limited by `skills.max_name_chars` (`CMA_SKILLS__MAX_NAME_CHARS`), whose default is `64`. Either shorten the name, or have the server's operator raise the setting to `80` or more in the settings file and restart the servers. The name limit can't be set above `255`.